**Does the conversation log count as evidence?**

*I assumed anything worked out in chat during a `/claude-api hillclimb` session was documented, since I can scroll back to it. Is that not enough?*

It isn't, because chat history is outside the record of an eval hill-climb. The record is the flow directory, `.claude/hillclimb/<flow>/`: `report.html`, `narrative.md` and the per-variant `vN/` files. Someone holding only that directory must be able to check every number behind the recommended variant of your Claude app.

In practice, any metric that shapes the choice has to appear in three places before the call is made: on the result rows, in the status table and in the report. A figure mentioned only in conversation can't support the recommendation until it has been added there.